**Q: Someone on my team insists the advisor tool only exists on Anthropic's own API. True?**

That's too narrow. The advisor tool, which pairs a faster executor model with a higher-intelligence advisor model that offers guidance mid-generation, runs on three platforms: the Claude API, Claude Platform on AWS, and Claude Models on Google Cloud (Anthropic managed).

Two limits are worth passing on to your teammate. First, the feature is in beta on all three, and Messages API requests need the `advisor-tool-2026-03-01` beta header. Second, it works with select models only, and the lists vary by platform. For example, Claude Mythos 5.2 is listed on the Claude API and on Google Cloud but not on Claude Platform on AWS.